**`default` and `slack_default` under `items.sources`**

`default` and `slack_default` are two of the six settings-level members of `items.sources.guest_policy` and `items.sources.instructions` in the Anthropic Terraform provider's `anthropic_beta_claude_tag_slack_channels` data source. Those attributes report where a Slack channel's guest policy and instructions come from. The schema lists no nested attributes for either member. The channel and workspace members differ, since they carry identifiers such as `slack_channel_id` and `slack_workspace_id`.

```
items.sources.guest_policy.default
items.sources.guest_policy.slack_default
items.sources.instructions.default
items.sources.instructions.slack_default
```